The "should this be an agent?" checklist is part of the agent playbook of Anthropic's forward deployed engineering (FDE) team, and it is applied once simpler options are ruled out. It has two halves. Technical shape asks "can an agent do this work well?" and commercial shape asks "should we build it?" If the answer is yes, or mostly yes, across the checklist, the team advises an agent build. The playbook defines a good agent-shaped use case as one that both leverages the reasoning capabilities of models and provides the business with real impact.